**Every local session route I try in the Compliance API gives 404, even the list. Did I mistype the path?**

Read the error message first. If it says `Local sessions are not available.`, the path is fine: local sessions (conversations run on users' machines) are not available to your parent organization. In that situation all three endpoints under `/v1/compliance/apps/sessions/local` answer the same way, whether you list sessions, retrieve one session's metadata, or request its messages. These endpoints are offered only to Claude Enterprise organizations.

A 503 from those endpoints means something else. It is returned while session listings or captured content are temporarily unavailable, so it describes a passing condition rather than your organization's access.